A veteran history teacher likes to reshape any plan she is handed, cutting here and swapping there. With an AI-generated lesson, she cannot tell which parts hold the lesson together and which are free to change.

One Output/Formatting criterion in the rubrics of Anthropic's k12-teacher-skills repository speaks to her situation: "designed for teacher adaptation." It says teacher-facing outputs should explicitly note which elements are non-negotiable and why. The elements it lists are curriculum sequence, grade-level demand and discourse structure.

The stated purpose is that teachers who want to adapt have a principled basis for knowing what to preserve. Both parts matter, the marking of the fixed elements and the reasons for them. A plan that meets the criterion would show her what to keep, explain each choice, and let her make her edits around those elements.